**Q: I'm new to Claude Desktop on 3P. Can someone walk me through importing my history by logging in to claude.ai? I'd rather not deal with files.**

In Claude Desktop on third-party (3P), open the import wizard from **Settings > Import & export** with **Import…**. Your administrator must have turned import on first. On the first step:

1. Click **Sign in to claude.ai…**. Your browser opens claude.ai.
2. Sign in if prompted.
3. Choose an organization if your account belongs to more than one.
4. Click **Authorize**.
5. Return to Claude Desktop and click **Fetch export**.

The wizard then requests an export from claude.ai, downloads it, and shows what it found. Team and Enterprise workspaces need member data export enabled by an owner. Members of claude.ai organizations that use customer-managed encryption keys can't import by signing in.